**Can I scope WebSearch with a specifier like WebFetch?**

*WebFetch lets me write `WebFetch(domain:example.com)` in Claude Code permission rules, so I figured WebSearch works the same way. What do I put in its parentheses?*

Nothing, because `WebSearch` takes no specifier. You allow or deny the tool as a whole by writing the plain name:

```
WebSearch
```

The same bare-name style is how you match all uses of other tools, such as `ExitPlanMode`, which presents a plan for approval and exits plan mode, or `ShareOnboardingGuide`, which uploads `ONBOARDING.md` and returns a share link. Write the tool's name and leave the parentheses off. Domain matching with the `domain:` prefix is the WebFetch rule format.